**Rebinding `Ctrl+S`, `Ctrl+T`, and `Ctrl+G` in agent view**

Users who wanted different shortcuts in Claude Code's agent view, the research-preview screen for background sessions, could not change `Ctrl+S`, `Ctrl+T`, or `Ctrl+G` before v2.1.257, since custom bindings had no effect there. That version tied the three keys to configurable entries in two contexts. The `Chat` context's `chat:externalEditor` binding controlled `Ctrl+G`, while the `Agents` context supplied `agents:switchView` for `Ctrl+S` and `agents:togglePin` for `Ctrl+T`. The entries to edit for all three are in `keybindings.json`.